Why does the published key set lack a new public key after you added it to the settings of a self-hosted Claude Managed Agents server? The list of extra PEM public keys gets to your web host only after `export-issuer` receives it and you republish the files it produces. Every URL serving your keys needs the update after a key change. The list lives in `agent_identity.published_key_files`, which is meant for signing key rotation and doesn't cause the server to sign agent tokens with those keys.